Claude Code can export OpenTelemetry data once telemetry is enabled, whether it runs on developer machines or on cloud workstations. The export covers sessions, active time, lines of code, commits, pull requests, tokens and cost, each broken down by user, team and model. Anthropic's October 27, 2026 article "Manage costs and demonstrate ROI for Claude Code on Google Cloud" adds that the most recent Claude Code releases also split usage by skill, plugin, agent and MCP server. That extra breakdown shows which of an organization's internal skills and plugins get adopted.